Jeff Rubin, Senior Vice President and Chief Digital Officer at Syracuse University, said in Anthropic's customer Q&A that cheating is not new and has been around as long as education. He did not think teachers should teach to the group that wants to cheat. They should teach to the students who want to learn, he said, and for those students AI means they can learn even more, faster.